The IT help desk at a software company fields the same question every week from contractors who reach the Claude Code sign-in page and don't know whether it is meant for them. A wiki page with the answer exists, but few people find it.

The Claude apps gateway can put the answer at sign-in. The optional top-level `login_notice` key in `gateway.yaml` holds a notice of up to 500 characters:

```yaml
login_notice: This gateway is for Example Corp staff. For access questions, email it-help@example.com.
```

The administrator should write it for a wide audience. The notice is displayed before sign-in, so anyone who can reach the gateway can read it, whether or not they have access. `login_notice` requires Claude Code v2.1.319 or later on every gateway replica, and showing it on the terminal sign-in screen also requires that version on the developer's machine.